Listing evaluations and viewing one evaluation's detail in Zoom's Quality Management API both run through a path with the singular word "evaluation". The list call is `GET /qm/evaluation`, and adding an identifier, as in `GET /qm/evaluation/{evaluationId}`, gives the detail view. In the endpoint inventory of the Zoom plugin from Anthropic's knowledge-work-plugins repository, the list call carries the operation ID `Listevaluations`, with a lowercase "e", while the detail call is `EvaluationDetail`.